Wanting to greet people by name, the maker of a wedding-RSVP site adds `profile` to the scopes in its Claude login. Logins break immediately.

In signing in with Claude, a Beta Service that can change, an app can request only scopes that are allowed for it. The symptom of asking for a disallowed scope depends on where the request goes:

* A standard authorization request shows an error page, with no redirect back to the app.
* The pushed authorization request (PAR) endpoint, `https://auth.claude.com/v1/oauth/par`, or the token endpoint, `https://auth.claude.com/v1/oauth/token`, returns `invalid_scope`.

Both symptoms have the same two remedies. The developer can turn the scope on from the app's **Permissions** tab, or stop requesting it. Since the greeting needs the `name` claim, which requires `profile`, this site turns the scope on.